To be safe, a solo developer named Ingrid set her contract-summary tool to the most thorough level she had tried on the Claude API and never revisited it. Users now complain about the wait, and she has no method for choosing a better value.

The setting is effort (`output_config.effort`), which governs how many tokens the model spends on thinking, text and tool calls. Lower effort trades some capability for a shorter total response time. The way to tune it is empirical:

1. Start at the model's default. Levels and defaults vary by model and generation; for Opus 5.5 the default is medium.
2. Step down until the eval, a set of test tasks graded for accuracy, shows accuracy slipping.
3. Raise effort only when the accuracy gain justifies the extra wait.

Ingrid should include hard cases, because a lower effort may pass every eval task and still fail a harder request later.